**Anthropic Ruby SDK 1.69.0: `workspace_id`, usage reports and vault tokens**

`workspace_id` became a request option in version 1.69.0 of the Anthropic Ruby SDK, released on 2026-09-04, and it serves multi-workspace credentials. That release made two other API changes. Usage reports gained Claude Tag category and user breakdowns. The length limit for a Managed Agents vault refresh token was raised to 8192 characters.